**I've just installed Agent SDK Dev and I'm a bit lost. How do I get a new project going, and what will it ask me?**

Run the `/new-sdk-app` command:

```
/new-sdk-app
```

This command of the Agent SDK Dev plugin creates a new Claude Agent SDK project, and it collects what it needs through interactive prompts. You will be asked four things: which language you want (TypeScript or Python), the name of the project, the type of agent, and the starting point. It helps to have settled on a language and a project name before you begin, since both are among the prompts. Agent SDK Dev is the Claude Agent SDK Development Plugin listed on the Claude plugin marketplace.